# Questions and answers: calls made for a single user profile

The Claude API's beta User Profiles API gives each registered end customer a profile ID. Several endpoints take that ID in the path as `{user_profile_id}` and act for that customer.

**How does a platform get an end customer to the Verification Portal?**
It calls Create Action URL, `POST /v1/user_profiles/{user_profile_id}/action_urls`, which creates a link sending the profile's end customer there. A separate endpoint, Create Enrollment URL at `POST /v1/user_profiles/{user_profile_id}/enrollment_url`, creates a link that sends the customer to the Verification Portal from Claude Platform on AWS.

**Where can a platform see a profile's encryption keys and storage buckets for Claude on Google Cloud's Agent Platform?**
Get Google-Managed Data Controls reports them at `GET /v1/user_profiles/{user_profile_id}/providers/google/data_controls`. The response includes a status for each region.

**What can be changed, and how?**
A `POST` to the same path, `/v1/user_profiles/{user_profile_id}/providers/google/data_controls`, is Update Google-Managed Data Controls. It can turn a control on, turn it off, or replace the key or bucket set for a region.

**Must an update repeat every region's settings?**
No. Suppose a profile has keys set for two regions and the platform wants a different key in one of them. The request needs to cover only that region, because controls and regions left out stay as they are. Omitting a control from the request therefore does not turn it off.